**Worked example: two calculator calls in one Claude API response**

An application gives Claude a calculator tool through the Claude API, and a user asks, "What's 10 + 10 and what's 30 + 30?" A single response can request more than one tool call, so Claude might reply with two separate tool use blocks, each a request to run the calculator once:

| Tool use block ID | Calculation requested |
|---|---|
| `ab3` | 10 + 10 |
| `po9` | 30 + 30 |

Every tool call receives its own unique ID. The server runs both calculations and reports each in a tool result block, the structure that returns a tool's output to Claude. In this run the server lists the answer for `po9` first. As Python dictionaries, the two blocks are:

```python
{
    "type": "tool_result",
    "tool_use_id": "po9",
    "content": "60",
    "is_error": False
}

{
    "type": "tool_result",
    "tool_use_id": "ab3",
    "content": "20",
    "is_error": False
}
```

The order is the reverse of the requests, and that causes no confusion. Each `tool_use_id` matches the `id` of the tool use block that it corresponds to, so Claude can tell that 60 answers 30 + 30 and that 20 answers 10 + 10. The pairing comes from the IDs, which is why the server has to copy them accurately: placing `ab3` on the result 60 would label it as the answer to 10 + 10.

Notice also that the outputs are written as `"60"` and `"20"`, because `content` holds the tool's output serialized as a string.